A marina's Java team moves its berth-booking agent from an open test setup to a locked-down one, and every attempt to start a conversation now returns a 400 error. The agent runs on Claude Managed Agents (beta) and uses a tide-table service through a Model Context Protocol (MCP) server. Under `limited` networking, session creation compares the host of each declared MCP server with the environment's allowed list and fails when the host is missing.

There are two fixes, both in the environment's networking. One is to add the tide server's host to `allowed_hosts`, spelled `allowedHosts` in Java and PHP and `AllowedHosts` in C# and Go. The other is to set `allow_mcp_servers` to `true`, which turns the host check off. Java writes that field `allowMcpServers`, PHP `allowMCPServers`, C# `AllowMcpServers` and Go `AllowMCPServers`.